After a scripted migration, the developer of a travel-itinerary planner notices that transcript files keep landing in the Google Cloud bucket she meant to leave. Her request changed only one workspace setting.

Under Enterprise Frontier Safeguards (EFS, in beta), two workspace fields can name a customer-owned bucket: `safeguards_storage` and `transcripts_storage`. Detaching through the Claude Platform Admin API means setting each field that names the bucket to type `internal`, and both fit in one request. In the Python SDK:

```python
client = anthropic.Anthropic()

workspace = client.beta.organization.workspaces.update(
    "wrkspc_01AbCdEfGhJkLmNpQrStUvWx",
    inference_data_privacy={
        "safeguards_storage": {"type": "internal"},
        "transcripts_storage": {"type": "internal"},
        "human_review": {"type": "enabled"},
    },
    betas=["efs-2026-10-01"],
)
```

With both fields on `internal`, the bucket receives no more Transcripts or Safety Case files from that workspace. The `human_review` value is included because Anthropic can refuse a detach that leaves Anthropic Human Review off.